**Is there a list of what to go through when estimating a Claude API app's cost from its code? I don't want to miss a category.**

A code-based estimate covers eleven areas:

1. Prefix: the system prompt and tool schemas
2. Reference material inlined into requests
3. Tools: schema tokens, and which requests need which tools
4. The agent loop: depth and accumulated tool results
5. Dynamic workflows, if the app uses Managed Agents
6. Media: images, PDFs and large files
7. Output: visible response length and `max_tokens`
8. Model and `effort`
9. Caching: `cache_control` breakpoints and the cache token fields
10. Latency tolerance: whether some work can batch
11. Price modifiers: parameters billed at a premium, such as `speed` or `inference_geo`, plus billed refusals

The shape of the workload, as these areas reveal it, decides which levers are worth pulling.